Druggability, tractability, DepMap essentiality, safety liabilities, clinical evidence and target intelligence enrich the 42K+ human genes that the Amass Connector offers Claude, according to its Claude marketplace listing. Cross-links connect those genes to drugs, trials and publications. Amass groups its data into collections called Cores, and this gene collection is GeneCore.